**Anthropic's HackerOne submission form**

Anthropic's HackerOne submission form is the web form for reporting security vulnerabilities to Anthropic, and vulnerabilities in Claude Code are among those it accepts. The form is located at this address:

`https://hackerone.com/4f1f16ba-10d3-4d09-9ecc-c721aad90f24/embedded_submissions/new`

It sits on hackerone.com because Anthropic manages its security program through HackerOne. To report a problem, open the address and submit the vulnerability there.